Raw PDF bytes need one conversion before they can travel inline in a Claude API request from Go. Standard base64 encoding turns the byte slice, called `pdfBytes` here, into a string:

```go
source := anthropic.Base64PDFSourceParam{
    Data: base64.StdEncoding.EncodeToString(pdfBytes),
}
```

The unencoded bytes do not belong in that field. In the Anthropic Go SDK, the encoded string is what fills `Data` on `anthropic.Base64PDFSourceParam`, and the struct is then passed to `anthropic.NewDocumentBlock`.